`onLiveTranscriptionStatus` is one of five live transcription callbacks that the `BotDelegate` class stubs out in the Zoom plugin's Linux example for the Zoom Video SDK. The other four are `onLiveTranscriptionMsgReceived`, `onLiveTranscriptionMsgInfoReceived`, `onLiveTranscriptionMsgError` and `onOriginalLanguageMsgReceived`. Each overrides a method of `IZoomVideoSDKDelegate` with an empty body.

```cpp
virtual void onLiveTranscriptionStatus(ZoomVideoSDKLiveTranscriptionStatus) override {}
virtual void onLiveTranscriptionMsgReceived(const zchar_t*, IZoomVideoSDKUser*,
                                           ZoomVideoSDKLiveTranscriptionOperationType) override {}
virtual void onLiveTranscriptionMsgInfoReceived(ILiveTranscriptionMessageInfo*) override {}
virtual void onLiveTranscriptionMsgError(ILiveTranscriptionLanguage*,
                                        ILiveTranscriptionLanguage*) override {}
virtual void onOriginalLanguageMsgReceived(ILiveTranscriptionMessageInfo*) override {}
```